A developer on a sales-reporting dashboard has the ID of a file held on Claude Platform and needs its contents in her Java service. Her other calls return typed objects such as `Message`, so she looks for a similar parsed type, finds none, and starts writing a separate HTTP request of her own.

Some Claude API responses aren't necessarily parsed as JSON, and a file download is one example. For these, the Anthropic Java SDK defines methods that return a binary response of type `com.anthropic.core.http.HttpResponse`. With `client` as her `AnthropicClient`, she passes the file ID to `download`:

```java
import com.anthropic.core.http.HttpResponse;

HttpResponse response = client.files().download("file_abc123");
```

The content is available through `response.body()`. From there she can copy it to a file with `Files.copy` or move it to any `OutputStream` with `transferTo`.